**Zoom Video SDK for Web is event-driven**

The Zoom Video SDK for Web, Zoom's JavaScript library for custom video sessions in the browser, is event-driven, and an application must listen for events. The Zoom plugin's video-sdk/web skill in anthropics/knowledge-work-plugins flags this point as **CRITICAL** and covers it in `examples/event-handling.md`. Listeners are registered on the client with `client.on`, as in this handler for incoming chat messages:

```javascript
client.on('chat-on-message', (payload) => {
  console.log(`${payload.sender.name}: ${payload.message}`);
});
```